**Q: We reach our servers through a jump host. I was told Claude Desktop never delegates GSSAPI credentials, so I can leave that line in my SSH config, right?**

That holds for the destination but not for the jump host. On its connection to the remote machine where Claude Code runs, Claude Desktop leaves `GSSAPIDelegateCredentials` off regardless of the user's SSH config. At a jump host, which is the machine that the connection passes through on the way, Desktop follows the `GSSAPIDelegateCredentials` setting as the user configured it.

Check what the SSH config sets for the jump host, and remove `GSSAPIDelegateCredentials` for that host unless you want it to apply there.